**Linear personal API key for Claude Tag**

A Linear personal API key is the credential behind Claude Tag's Linear connector. The admin should create it from a dedicated Linear seat set aside for Claude, not from the admin's own account. Because the key belongs to that seat, Claude's activity appears under the seat in Linear's audit log. Linear's guide for creating the key is at https://linear.app/developers/graphql#personal-api-keys.